A warning that a credential entry was degraded to `mode: "deny"` means Claude Code found an invalid but recoverable entry in the organization's managed `sandbox.credentials` setting. Entries it can't recover are removed, while valid ones remain in force. The wider `sandbox` block also survives a single bad value on v2.1.283 or later, because Claude Code validates each field on its own. Before that version, an invalid value outside `credentials` caused all `sandbox` fields other than `credentials` to be discarded.